A `max_tokens: 0` request is the Claude API's way to pre-warm the prompt cache, and it refuses `thinking.type: "enabled"` with an `invalid_request_error`. That setting is extended thinking, which only Claude 4.6 and earlier models and Claude Mythos Preview accept. Pre-warms are meant to mirror the thinking settings of real traffic, since those settings are rendered into the prompt. For extended-thinking traffic the mirror cannot be built, because the one setting that would have to be copied is the one the request rejects.